A backend developer keeps her team's production data in MongoDB Atlas, while a colleague works with a different kind of MongoDB deployment. Both want Claude connected to their databases and ask whether one plugin will serve them both.

It will not. MongoDB Atlas (Managed MCP), a plugin listed in the Claude marketplace, connects only to MongoDB Atlas clusters, and it does so through the Atlas Managed MCP Server. That fits the developer whose data lives in Atlas.

Her colleague needs something else. According to the plugin's listing, anyone running a different MongoDB deployment, or anyone who wants to run a local MongoDB MCP Server, should install the MongoDB (Self-Managed MCP) plugin instead. The developer therefore adds MongoDB Atlas (Managed MCP) to Claude, and her colleague installs MongoDB (Self-Managed MCP).